**Beat/miss analysis compared with key metrics analysis**

The equity-research earnings command in Anthropic's anthropics/financial-services repository asks Claude for two separate analyses of a company's quarter. They answer different questions.

| | Beat/miss analysis | Key metrics analysis |
|---|---|---|
| Focus | Results against expectations | Revenue mix, margins and outlook |
| Revenue | Versus consensus, as a beat or miss in dollars or percent | Broken down by segment and geography |
| Profitability | EPS (earnings per share) versus consensus, in dollars or percent | Gross, operating and net margin trends |
| Segments | Key segment performance versus expectations | Part of the revenue breakdown |
| Outlook | Not listed | Guidance raised, maintained or lowered; updated forward estimates |

A beat means the reported figure exceeded the consensus estimate, and a miss means it fell short. The command does not accept the gap alone: the beat/miss analysis must also explain why results differed.

Both analyses surface on the first page of the report template. That page shows the rating and the price target next to its prior value, then a list of key takeaways, then a results snapshot table. The table sets actual against consensus for revenue, EPS and gross margin and gives the beat or miss for each, with the gross margin difference expressed in basis points (hundredths of a percentage point).

The same topics reappear among the 8-12 charts that the command wants embedded in the report. A beat/miss summary chart matches the first analysis. Charts of margin trends, revenue by segment and estimate revisions match the second. The list also includes quarterly revenue progression, quarterly EPS progression and valuation charts.